Finding out how current a table is takes one query in a skill generated from Anthropic's data plugin template: select the maximum of the date column, aliased `latest_data`.

```sql
SELECT MAX([DATE_COLUMN]) as latest_data FROM [TABLE]
```

Above that query, the skill lists how often each table updates and its typical lag. Both pieces sit under Data Freshness in the template of the data-context-extractor skill, found in the anthropics/knowledge-work-plugins GitHub repository.